Formula injection defense is a requirement of the integration-management skill in Anthropic's corporate-legal plugin. Before writing any cell in Excel, Sheets or CSV output, Claude must neutralize formula injection. The skill treats counterparty-sourced text as attacker-controlled, and lists contract quotes, party names, registered agent data and CLM exports as examples. It warns that a cell starting with `=`, `+`, `-`, `@` or certain whitespace characters, such as a tab or line break, will be interpreted as a formula or break the row structure.